The `create` method on `client.organization.workspaces` adds a workspace to a Claude Platform organization from the Anthropic Python SDK. It is an Admin API call, so put an Admin API key in the `ANTHROPIC_API_KEY` environment variable before running it.

```python
import anthropic

client = anthropic.Anthropic()

workspace = client.organization.workspaces.create(name="Production")

print(f"id: {workspace.id}")
print(f"name: {workspace.name}")
```

The `name` argument labels the new workspace. The returned object exposes `id`, an identifier with the `wrkspc_` prefix, along with `name`.